A furniture maker is surprised when a forecasting session asks him what he pays each month in rent and other fixed costs, since he assumed his accounting software would already project that. He uses Zoho Books, and the cash-flow-snapshot skill in Anthropic's small-business plugin records two gaps there: no bill object and no cash-flow report. Recurring fixed costs therefore come either from the owner or from recurring expenses. The forecast itself is built from invoice due dates and purchase-order expected dates, not from a ledger projection. The skill tells Claude to state this in the sources line, the part of the output that lists what the forecast was built from, so the furniture maker can see that the figures rest on those dates and his own fixed-cost inputs.